**Worked example: reading a `ServiceAccount` object (Claude API)**

A call to Create Service Account (`POST /v1/organizations/service_accounts`) returns a `ServiceAccount` object, the record of a named non-human identity in your organization. Here is a response with illustrative values:

```json
{
  "id": "svac_01SDCCSbTxrXDpWc1phhtcfK",
  "archived_at": null,
  "archived_by_actor_id": null,
  "created_at": "2024-10-30T23:58:27.427722Z",
  "created_by_actor_id": null,
  "description": "Deploys from CI",
  "name": "ci-deploy-bot",
  "organization_role": "developer",
  "type": "service_account",
  "updated_at": "2024-10-30T23:58:27.427722Z",
  "updated_by_actor_id": null
}
```

The eleven fields fall into three groups.

**Identity.** `type` is `"service_account"`. The `id` is a tagged ID, and its `svac_` prefix marks it as belonging to a service account. `name` is the slug the admin chose, and `organization_role` is the org-level role, `"developer"` or `"admin"`. The `description` field holds optional free text. In the request it may be a string of up to 2000 characters or null, and the response types it as a string or null as well.

**Time.** `created_at` and `updated_at` are date-time strings for creation and for the last update. `archived_at` is a date-time string or null, and a value there means the service account is archived. It is null above, so this account is not marked as archived.

**Actors.** `created_by_actor_id`, `updated_by_actor_id` and `archived_by_actor_id` name whoever created, last updated or archived the account. Each holds a tagged ID that starts with `user_` or `svac_`. All three may also be null, as they are in this example, so code that parses the object has to handle both cases.